At a university with hundreds of staff on Claude Enterprise, an IT analyst pulls a report of everyone's spending caps and finds only 20 people in it. He tries adding `page=2`, which is not how this endpoint pages. List Effective Spend Limits, a beta organization endpoint of the Claude API that serves Claude Enterprise organizations only (not Claude Console ones), returns 20 members per page by default and uses cursors. Every response has a `next_page` field, either a string or null. When it is a string, he passes it unchanged as the `page` query parameter of the following request. The cursor is opaque, so it should not be parsed or built by hand.

```bash
curl -G https://api.anthropic.com/v1/organizations/spend_limits/effective \
    --data-urlencode "page=$NEXT_PAGE" \
    -H 'anthropic-version: 2026-10-21' \
    -H "Authorization: Bearer $ANTHROPIC_API_KEY"
```

Here `$NEXT_PAGE` holds the previous response's `next_page` value.